**Q: I've always treated chunk summaries as a search trick. Once the right chunk is found, isn't passing the summary to the model just redundant?**

The Claude Cookbook retrieval augmented generation (RAG) guide, published July 2, 2024, takes a different view. Its summary indexing approach includes summaries in both phases: embedding, where the summary is combined with the chunk heading and text, and retrieval, where it goes into the context given to the LLM. The reasoning is that the two pieces do different jobs. The summary offers a concise overview of each relevant chunk, and the full text supplies the detailed information. Having both is meant to give the LLM a more comprehensive and focused context. The guide presents the benefit as a possibility rather than a promise: it could lead to more accurate and relevant answers.